Beta Service status covers the whole Sign in with Claude feature and marks it as prerelease software. Anthropic provides it under the customer's agreement, for example the Commercial Terms of Service (https://www.anthropic.com/legal/commercial-terms), together with the Service Specific Terms (https://www.anthropic.com/legal/service-specific-terms). While the beta lasts, its endpoints, its parameters and its behavior can all change. Anthropic also warns that the feature might not be suitable for production use.